**Checking implementations against plans and standards**

Plans, coding standards and architectural principles are the three yardsticks used when an implementation is evaluated within the Superpowers framework for Claude Code. The evaluation is performed by an agent that is included with the plugin. On the Superpowers page in the Claude marketplace, that agent is identified by the name code-reviewer.